Diego prepares a fresh Linux workstation so he can run Claude Code inside the sandbox runtime (`@anthropic-ai/sandbox-runtime`, a beta research preview that isolates the whole process). He installed `bubblewrap` and `socat` and figured he was done, since Claude Code already comes with `ripgrep`.

He needs one more package. On Linux and WSL2 the runtime depends on `bubblewrap`, `socat`, and `ripgrep`. The copy of `ripgrep` bundled with Claude Code doesn't help here, because the standalone runtime looks for it on the PATH. Diego should install `ripgrep` with his distribution's package manager.

His colleague Hannah, on a MacBook, skips this whole step. On macOS the runtime uses the built-in Seatbelt sandbox, so no extra packages are required.